**Q: 404 when reading `anthropic_beta_organization_webhook`. Why?**

The Anthropic Terraform provider documents two situations in which the API returns a 404 for this data source. The first is that Anthropic has not enabled the feature for your organization. The second concerns the token: an `org:admin` token tied to a workspace other than the default one also produces a 404. The data source reads a webhook endpoint that belongs to the organization rather than to a workspace, and it needs an organization-level credential. Check which workspace your `org:admin` token is tied to, and whether the feature has been enabled for your organization.